A resumption token is what continues a `pause_turn` response when a request that uses the Claude API's advisor tool (beta) also enables Resumable Messages, which are in beta as well. A `pause_turn` stop reason can occur while the executor model's call to the advisor model is still pending. Use the token that belongs to the paused response. A continuation request that enables Resumable Messages and has no token can return a 400 error.